A triage tool for a city's pothole and streetlight reports wants careful judgment on severity. It also wants tidy output, so it requires Claude to call one specific tool, and a fallback path writes the first characters of Claude's reply in advance. Some requests now fail, and others come back with no reasoning.

Both techniques conflict with thinking, the reasoning that Claude does before answering in the Claude Messages API. Requiring the tool is a forced tool call, and supplying the start of the reply is a prefill. With either one, the request skips thinking or returns an error.

A successful response is therefore no proof that Claude reasoned first. If severity judgments need thinking, the developer removes the forced call and the prefill from those requests and sets `thinking={"type": "adaptive"}` in Python.